**Q: If I ask Claude to send a customer a payment reminder through the Intuit QuickBooks plugin, I get to see it and approve it first, correct?**

Correct, according to the Intuit QuickBooks listing in the Claude marketplace. The Intuit QuickBooks Plugin for Claude lets you add customers and products, then generate and send payment links and reminders. The listing says this happens "always with a clear preview and your confirmation before anything goes out." In practice, the order described is that you see a preview of the payment link or reminder, you confirm it, and only then is it sent.